Agent Skills, the folders of instructions, scripts and resources that agents load on demand, showed three trends as adoption grew, according to Anthropic's January 22, 2026 article. Skills were getting more complex, they worked alongside MCP (the standard that connects agents to external tools and data), and non-developers were building them. On complexity, Anthropic noted that early skills were simple documentation references. Later ones became multi-step workflows that coordinate data retrieval, complex calculations and formatted output across multiple tools.